**My Claude Code webhook channel listens on 127.0.0.1, so nothing untrusted can post to it, right?**

Only partly. Binding to `127.0.0.1` blocks other machines, but a web page on your own machine can still reach the port. The example webhook channel, an MCP server that forwards POSTs into a Claude Code session, runs `Bun.serve` on hostname `127.0.0.1` and port 8788 (any open port works), then adds checks in its `fetch` handler:

```ts
const local = /^(localhost|127\.0\.0\.1)(:\d+)?$/i.test(req.headers.get('host') ?? '')
if (!local || req.headers.has('origin')) return new Response('forbidden', { status: 403 })
if (req.method !== 'POST') return new Response('POST only', { status: 405 })
```

A non-local `Host` gets 403, which stops DNS rebinding. So does any `Origin` header, which browsers add to a POST or cross-site read. Non-POST requests get 405. Channels are in research preview, and Team and Enterprise organizations must explicitly enable them.